**Worked example: one parcel and a large run of orders with the Shippo connector for Claude**

Consider an online shop with a Shippo account that has added the Shippo connector from the Claude marketplace. Shippo is multi-carrier shipping software for e-commerce businesses, marketplaces, and platforms, and the connector is described as serving anything from a single package to high volume. Two situations show the two ends of that range.

*Monday: a single package.* The shop has one order to send.

1. The owner asks Claude to validate and standardize the customer's address.
2. Claude compares real-time rates. Shippo's one API reaches USPS, UPS, FedEx, DHL, and 40+ more carriers worldwide.
3. The owner picks a rate, and the connector creates the shipment and buys the label.
4. Later, the owner asks Claude to track the package. Had the label turned out to be unneeded, the connector could also refund it.

*Friday: high volume.* The shop now has many orders, some of them going abroad.

1. The connector runs a batch shipment for the orders.
2. It handles customs for the international ones.
3. It generates a manifest.
4. It schedules a pickup.

On both days, all of the work is done against the shop's own Shippo account. The connector also keeps read and write as separate tools, so actions that change state can require approval before they go through.